The IDC Business Value Solution Brief for Claude Code, sponsored by Anthropic, drew on interviews that IDC held with engineering leaders at companies in financial services, manufacturing, healthcare, and professional services. IDC asked how they use Claude Code, where in the software development life cycle (SDLC) they see the most value, and how the tool affects the future of their teams' work. The interviews took place in Q1 and early Q2 of 2026, a time when most of the organizations were only months into broad production use.